**Q: Does the Chargebee plugin for Claude have anything for metadata, such as filters or response fields, or only tools for business records?**

It has two metadata tools, both under the `data_lookup-` prefix in the plugin's Claude marketplace listing:

- `data_lookup-get_filter_conditions_metadata_tool`
- `data_lookup-get_response_field_metadata_tool`

Their names indicate the split: one gets metadata about filter conditions, and the other gets metadata about response fields. These two make up the whole `data_lookup` group. The plugin's other lookup groups are named for kinds of Chargebee records, namely `customer_lookup`, `products_lookup`, `subscription_lookup`, `payment_intent_lookup` and `invoice_lookup`.